# Briefing: before deploying the Managed Agents TypeScript MCP server

**Subject.** The HTTP path of `managed-agents/mcp-server-typescript` in anthropics/claude-quickstarts, an MCP server that lets Claude clients drive the Claude Managed Agents in a workspace.

**The exposure.** The quickstart's README warns that whoever holds the HTTP server's bearer token can list, read and run every agent in the workspace that the server's Anthropic credentials belong to. The bill goes to those credentials. Two settings narrow this, and both appear in `.env.example`.

**`ALLOWED_AGENT_IDS`.** This is a comma-separated list of agent IDs, and the README says to set it before you deploy. Once it is set:

- `list_agents` returns only the listed agents.
- `get_agent` and `create_session` refuse anything else.
- Each tool that takes a `session_id` first checks that the session belongs to one of the listed agents.

The check sits in `src/scope.ts` alongside ID validation, and every tool passes through it.

**`ALLOWED_HOSTS`.** This holds the public hostname that clients will use. The HTTP entrypoint, `src/server-http.ts`, applies bearer auth plus Host and Origin checks, and it binds the loopback address `127.0.0.1` by default. Give it a different `HOST` and it refuses to start until `ALLOWED_HOSTS` is set.

**Shipping it.** A `Dockerfile` is included for deploying the HTTP path to Fly, Railway, Render or Cloud Run. The Docker build installs from `bun.lock` with `--frozen-lockfile`, which is why that file is committed to the repository.

**More detail.** The quickstart's `skill.md` covers the rest under the heading "What the token can reach".